`effort` inside a per-session `model` override sets the effort level for that Managed Agents (beta) session. Such an override is the `model` field of an `agent_with_overrides` object passed at session create. The saved agent's own `effort` is not carried into it, so an override that omits `effort` runs at the default effort level of the model it names.

```
{type: "agent_with_overrides", id: "agent_abc123", model: {id: "claude-opus-5-6", effort: "high"}}
```